Renewing a parking permit on a council website should involve one small form, yet the agent built for it receives menus, banners and paragraphs each time it inspects the page.

In Claude's browser use tool (`browser_toolset_20260801`), the `read_page` member returns the accessibility tree and has three optional inputs that set its scope:

- `filter`: omitted, it returns every visible element; `"interactive"` returns only visible interactive elements; `"all"` also includes elements outside the viewport.
- `depth`: a cap on tree depth, with a default of 15 and a minimum of 1.
- `ref`: restricts the read to one element's subtree.

If an earlier read tagged the form `[ref_2]`, this input covers only its visible controls:

```json
{ "filter": "interactive", "depth": 5, "ref": "ref_2" }
```

The application's own browser code must honor these inputs, because nothing runs on Anthropic's side.